**Page size when listing thread events on Amazon Bedrock**

A single page of thread events from Claude Managed Agents on Amazon Bedrock holds at most 1000 results. That ceiling matches what a request gets when it specifies no page size, since 1000 is the default too. To ask the beta List Session Thread Events endpoint for smaller pages, such as 100 events at a time, pass an int32 value in the optional query parameter named `limit`.